A target date of "End April", no listed status and a champion still shown as TBD describe one entry in the work list of the MCP Tasks and Events Working Group. It is the only one of the group's three active items with a target date, and the only one with no named champion. That entry is the reference implementation in Tier-1 SDKs for the Model Context Protocol (MCP).